Frontier Code is a benchmark that Cognition, the company behind the AI software engineer Devin, built and uses to grade models. Cognition created it because existing benchmarks kept rewarding code that passed tests but wouldn't survive a real codebase. Silas Alberti, Cognition's SVP of Research, calls Frontier Code an "anti-slop" standard. It is one of a series of benchmarks against which Cognition evaluates frontier models.